A first miniprotein binder design panel in Claude Code depends on three things being in place: a machine with a GPU, the open-source design tools installed beforehand, and the skill that drives the workflow. For the skill, a user runs `/plugin marketplace add anthropics/life-sciences` to register Anthropic's life sciences marketplace, then `/plugin install binder-gauntlet@life-sciences`. That second command installs Binder Gauntlet, whose plugin ID is `binder-gauntlet@life-sciences`.